**What to call the top-level folder of a Terraform-published skill**

The folder name isn't a free choice: it has to match the `name` written in the frontmatter of `SKILL.md`. A skill whose frontmatter name is `my-skill` therefore keeps that file at `my-skill/SKILL.md`, with no subfolder in between. All of the skill's other files sit under the same `my-skill` folder. In the Anthropic Terraform provider, you express this layout through the `path` of each `file` block in an `anthropic_skill` resource.